**AWS or Google for a Mythos project with very long histories?**

*Deciding between Claude Platform on AWS and Claude Models on Google Cloud (Anthropic managed). The project uses Claude Mythos 5.2 and needs old turns summarized automatically.*

Between those two, Google Cloud (Anthropic managed) is the match. The feature you want is compaction, which replaces older context with a summary, and its Mythos coverage varies by cloud platform. Claude Models on Google Cloud (Anthropic managed) lists Claude Mythos 5.2, 5.1 and 5 for both the Messages API and Managed Agents, in beta. Claude Platform on AWS lists no Claude Mythos models for compaction in either product.

On the Messages API you opt in with a `compact_20260112` edit, while Managed Agents has compaction always on.